**Q: An IAM user created our Bedrock memory store and was renamed later. I assume the user ID is the steadier thing to match on in Terraform, and not the ARN?**

Your assumption holds. The Anthropic Terraform provider (public beta) reads a memory store, a named container for agent memories on Amazon Bedrock, through the `anthropic_beta_bedrock_memory_store` data source. There, `created_by.iam_user_actor` has two read-only Strings. `arn` is the IAM user's ARN at the time of the request, and `iam_user_id` is the IAM user's unique ID.

Renaming an IAM user changes its ARN but not its ID, so `iam_user_id` still matches the user after the rename.